A developer at a weather-alert service reads Claude responses in two ways: one module inspects the HTTP headers on a complete reply, and another opens the response as a stream. Planning a move of the `anthropic` Python SDK from 0.x to 1.x, she wants to know which module needs work.

Only the first one does. That module uses `.with_raw_response`, the accessor that returns the HTTP response instead of just the parsed message. In 0.x it returned `LegacyAPIResponse` on both the sync and async clients. In 1.x it returns `APIResponse` on sync clients and `AsyncAPIResponse` on async clients.

Those two classes are the ones `.with_streaming_response` already returned, so the streaming module carries over to 1.x without edits. Her review time belongs on the `.with_raw_response` call sites, where the returned type has changed.